Hana is building an admin screen for a retail chain, with buttons to view, edit and remove a single site. She wonders whether that takes three different URLs. In the Zoom Rooms API it takes one path with three methods, as the Zoom plugin's `rooms.md` in the anthropics/knowledge-work-plugins repository shows.

```
GET    /rooms/locations/{locationId}
PATCH  /rooms/locations/{locationId}
DELETE /rooms/locations/{locationId}
```

`GET` gets the Zoom Room location profile under the operation ID `getZRLocationProfile`. `PATCH` updates that profile under `updateZRLocationProfile`. `DELETE` deletes the location under `deleteAZRLocation`. Hana prefixes the path with the base URL `https://api.zoom.us/v2` and substitutes the location's ID for `{locationId}`. Scopes are defined per operation, so she checks the Zoom API Hub page for each of the three separately.